**What is Anthropic's Enterprise AI Transformation Guide for Retail?**

It is a guide that Anthropic published for retail organizations and announced in the claude.com article "How leading retailers are turning AI pilots into enterprise-wide transformation". According to the announcement, the guide identifies three steps that separate the AI leaders pulling ahead from the laggards. Anthropic says the material draws on its own work alongside organizations that are seeing measurable return on investment (ROI) from AI, and it describes the guide as a record of what those organizations are doing differently from the rest.